# How to request a role's permissions from the Claude Compliance API

List Compliance Role Permissions is the Claude Compliance API endpoint that returns the permissions a role grants in an organization. A call takes four steps.

**1. Gather two identifiers.** The endpoint uses the GET method, and its path has two parameters:

```
GET /v1/compliance/organizations/{org_uuid}/roles/{role_id}/permissions
```

`org_uuid` names the organization, and `role_id` names the role whose permissions you want.

**2. Set the shell variables.** Anthropic's curl example reads three of them: `ORG_UUID` and `ROLE_ID` fill the two path parameters, and `ANTHROPIC_COMPLIANCE_API_KEY` holds the key.

**3. Send the request.** The documented call goes to `https://api.anthropic.com` and carries two headers:

```bash
curl https://api.anthropic.com/v1/compliance/organizations/$ORG_UUID/roles/$ROLE_ID/permissions \
    -H 'anthropic-version: 2026-10-21' \
    -H "Authorization: Bearer $ANTHROPIC_COMPLIANCE_API_KEY"
```

In this example, the `anthropic-version` header is set to `2026-10-21`, and the key travels as a bearer token in the `Authorization` header.

**4. Read the response.** The example response with status 200 is a JSON object with three fields at its top level:

- `data` is an array that holds the permission objects.
- `has_more` is a boolean, `true` in the example.
- `next_page` is a token string, shown as `cGFnZV90b2tlbl9leGFtcGxlXzE3MzQ1Njc4OTA=`.

The permissions themselves are found inside `data`, while `has_more` and `next_page` sit beside the array rather than inside any permission object.